To continue a conversation with Enrich Labs' AI marketing agent from Claude, each of the agent's replies supplies a `sessionId`. Alongside that identifier, the reply carries the final answer, relevant links, and the actions and tools that were used. This reply format is described for the Helena by Enrich Labs connector, whose only listed tool is `send_turn`.